**Where certificate failures belong among Claude Code errors**

Trouble with an SSL certificate is troubleshot as a network problem in Claude Code. During login or startup it can appear as `SSL certificate error (...)`. An SSL certificate error may carry one of four codes: `UNSUPPORTED_CONSTRAINT_TYPE`, `NAME_CONSTRAINTS_WITHOUT_SANS`, `EXCLUDED_VIOLATION` or `PERMITTED_VIOLATION`. Other wordings in the same network group are `unable to get local issuer certificate`, `Self-signed certificate detected` and `SSL certificate verification failed`.